**Why an approval body gets rejected with 400**

An approval of a member's request for a higher spend limit fails when the new figure has a minus sign, has a fractional part, or isn't a valid decimal string. A value such as `"75000"` has the accepted form. It also fails when the recurring period is anything but monthly, and that case returns "period: not yet supported". These 400 responses come from the checks on `amount` and `period` at `POST /v1/organizations/spend_limit_increase_requests/{spend_limit_increase_request_id}/approve`, part of the public beta Claude Enterprise Admin API for Enterprise organizations that use usage credits.